**Q: How do I give Claude the conversation so far in a batch request? Also, my chat logs sometimes have two user messages in a row. Will that break things?**

Put the prior turns in `messages`, inside the `params` of each request sent to the beta `POST /v1/messages/batches` endpoint. Every message is an object with a `role` and `content`, and the model generates the next Message in the conversation:

```json
[{"role": "user", "content": "Hello, Claude"}]
```

You can send one `user` message or several `user` and `assistant` messages, up to 100,000 messages in a single request. Claude models are trained on alternating `user` and `assistant` turns, and consecutive turns with the same role are combined into a single turn, so your two user messages are treated as one.